**I came across something called ThoughtSpot Spotter while looking at add-ons for Claude. What is it, and who makes it?**

ThoughtSpot Spotter is a plugin from ThoughtSpot that appears in the Claude marketplace, at claude.com/marketplace/plugins/thoughtspot-spotter. Its listing carries the tagline "Your AI data analyst, from question to trusted insights" and also refers to it as "Spotter by ThoughtSpot." The tagline presents the plugin as an AI that does the work of a data analyst, starting from a person's question and ending in insights. The marketplace page includes an "Add to Claude" link, which opens in a new tab.